Getting a document out for electronic signature involves three tasks: checking it against a pre-signature checklist, setting the signing order, and sending it for execution. Anthropic's Legal Productivity Plugin, found in the GitHub repository anthropics/knowledge-work-plugins, groups these tasks into one skill. That skill is named signature-request, and its description begins "Prepare and route a document for e-signature". It does not give legal advice.